**Deny rules on `ExitWorktree`**

A deny rule on `ExitWorktree` alone once kept Claude within `.claude/worktrees/`. Claude Code 2.1.361, released January 6, 2027, changed that: denying only `ExitWorktree` stopped having this effect, with Claude Desktop as the exception. To keep Claude within `.claude/worktrees/` elsewhere, a user has to deny `EnterWorktree` in addition to `ExitWorktree`.